**Checking an MCP server's tools on your own computer**

Suppose a team has built an MCP server so that staff can book meeting rooms by asking Claude, and it wants to know whether the server's two tools are broken before anyone relies on them. The team needs something that runs locally and exercises each tool. The maintainers of MCP make a tool for this job, usable from a web browser or from the command line. It is called the MCP Inspector.